**Claude Sonnet 5.5 as executor: three things to know**

For a `claude-sonnet-5-5` executor (top-level `model`) in the Claude API's beta advisor tool:

- Valid advisors are `claude-mythos-5-2`, `claude-fable-5-2`, `claude-mythos-5-1`, `claude-fable-5-1`, `claude-mythos-5`, `claude-fable-5`, `claude-opus-5-6`, `claude-sonnet-5-6`, `claude-opus-5-5`, `claude-opus-5` and `claude-sonnet-5-5`. Claude Opus 4.8, Opus 4.7, Opus 4.6, Sonnet 5 and Sonnet 4.6 advisors return a 400.
- Each accepted advisor answers with `advisor_redacted_result`, the encrypted content type.
- Forced `tool_choice` is rejected, so the advisor call is nudged from the prompt.